A script that approves Slack channels for Claude shouldn't stop once the channel is set up with `enabled` at `true` (`Enabled` in C# and Go). Claude's first session in that channel needs its tools in place, so the access that the channel requires should be attached immediately afterward. In the beta Claude Tag API for Claude Enterprise organizations, each named set of access is called a Bundle, and the script attaches every Bundle the channel needs.